Upgrading the Anthropic Python SDK across a major version boundary is the step that changes the Claude API version your requests use. The `anthropic` package ties its API version to its major version, using the API version that was current when that major version was released. A new API version therefore comes with a new major version of the SDK. For instance, `2026-10-21` is first used by SDK version 2.0.0.